A seller holding an eRank CSV of Etsy phrases may want to import it into a personal keyword list, and later view or tidy what has been saved. With the Keyword Research for Etsy plugin for Claude, that list is kept in MakeBox, and phrases pasted from an eRank export can go into it. Saving, showing and cleaning up the list are handled, according to the marketplace listing, by the keep-keyword-list skill.